A research coordinator at a publishing house used to run her Cowork sessions on Anthropic's hosted infrastructure. One day that choice was gone, and she asked the company's platform engineer what had happened and when.

The engineer can find the answer in the Claude Compliance API activity feed, which has two activity types for running Cowork in the cloud. `org_cowork_remote_enabled` records that it was enabled for the organization, allowing members to run Cowork sessions in Anthropic-hosted remote environments. `org_cowork_remote_disabled` records that it was disabled, so members can no longer run sessions there.

```
GET /v1/compliance/activities?activity_types[]=org_cowork_remote_enabled&activity_types[]=org_cowork_remote_disabled
```

A recent `org_cowork_remote_disabled` entry would explain her symptom. Its `actor` field identifies who made the change, and `created_at`, an optional field, gives the time when present.